Suppose a company manages Claude Tag (a beta API for Claude Enterprise organizations only) with Terraform and also wants its Claude Console organization under Terraform. A Console organization isn't the same organization as the Enterprise one, so the configuration declares two provider blocks, one per organization. The Anthropic Terraform provider supports this arrangement through its multiple identities feature.